Two names, eager input streaming and fine-grained tool streaming, refer to one Claude API feature for long tool inputs. It works on user-defined tools, and it hands the application the tool's input while the model is still producing it, so the interface can display the input as it grows. There are two cautions. The input may arrive as invalid JSON, and the application has to deal with that case before it runs the tool. Anything surfaced early should also be confined to actions that can be undone.